An engineering manager returns from leave and must post an update to the team channel. He first needs to catch up on what was discussed, and he does not want anything sent until he has read it over.

The Slack (from Salesforce) interactive connector in Claude supports both needs. It can search and retrieve Slack conversations for context and generate message drafts. He edits a draft and formats it his way in a formatted preview, then reviews it before posting. Anthropic announced the connector on January 26, 2026 as one of nine interactive connectors, which are tools that appear right in the Claude conversation through MCP Apps. He gets started at claude.ai/directory, connecting apps under the "featured" section.